`LanguageModelSession` is the API through which Swift code calls Apple's on-device model in the Foundation Models framework, and since June 9, 2026 it can call Claude too. On that day Anthropic released a Swift package, in beta, that adds Claude to the framework as a server-side `LanguageModel`. The platforms named at release were iOS 27, macOS 27, visionOS 27, and watchOS 27 (beta).